"Claude Code for Financial Services" is an on-demand claude.com webinar that includes the experience of other teams in the industry. Its page says viewers will hear how other financial services teams are putting Claude Code and the Agent SDK into production, and it lists as a topic the practical approaches those engineering teams are using to accelerate development.